Before asking her manager for infrastructure, data analyst Priya wants to test whether retrieval over financial reports helps Claude answer questions. She does not want to stand up a server for a trial, yet she worries that prototype code will have to be thrown away.

The Claude Cookbook's Contextual Retrieval guide (September 2024) suits this stage. Its Python `VectorDB` class is a simple in-memory vector database, meaning it holds embeddings in memory, and it writes them to disk with pickle serialization. The guide chose this design because the code is easy to understand and the store requires no external dependencies.

The guide also sets a limit: for production use, it advises considering hosted vector database solutions. Priya's prototype is still worth building, because `VectorDB` follows the same interface patterns used with production solutions, which makes it easy to swap out for a hosted database later.